**Review comments on a draft Claude Tag setup runbook**

The draft describes pairing a Slack workspace with a Claude organization (Team or Enterprise plan) so that Claude Tag, Claude working in Slack channels, can start. Five lines need changes.

*Draft: "Send `@Claude connect please` in #partners."* Two problems. The message must be exactly `@Claude connect`, sent as a new message with no other text, after a Slack workspace admin has added the Claude app from the Slack Marketplace and run `/invite @Claude`. And #partners has guests, where Claude Tag can decline to reply. Use a guest-free channel that belongs only to this workspace.

*Draft: "The Owner copies the code from the channel."* Only the sender can see the one-time code. Unless the Owner is also the Slack admin, the admin has to pass it along, and it expires after 15 minutes.

*Draft: "Paste the code and you're done."* One action is missing. After the code goes into `Paste the pairing code` and `Connected to` appears with the workspace name, the Owner clicks `Pair workspace`. Claude Tag then joins like a new member with its own profile.

*Draft: "Select launch options, take a break, finish later."* The pairing survives leaving the page, but Launch step choices don't. Name the page too: Organization settings › Products › Claude Tag on claude.ai (claude.ai/admin-settings). The only steps outside it are the Slack app install, the connect message, and the Claude GitHub App install for teams connecting GitHub.

*Draft: "Claude Tag now has the Owner's tools."* It doesn't. Pairing passes along no existing access from the Owner, the Slack admin, or any member. Add a step for an Owner (on Enterprise, also a Claude Tag admin or a channel manager) to add connections.